Tomasz writes data pipelines and avoids the mouse. When Claude Code misbehaves in VS Code, he jots the glitch in a scratch file, intending to report it later, and usually forgets.

He can report it from the keyboard instead. In the Claude Code VS Code extension, typing `/bug` or `/feedback` in the prompt box opens the problem report, the same one that **Report a problem** in the command menu opens. Any description he types along with the command prefills the report:

```
/bug the panel stops responding after I paste a long SQL query
```

The description is optional, so `/bug` or `/feedback` alone works too. These commands need Claude Code v2.1.229 or later. If his organization's policy turns product feedback off, both commands show a notice instead of opening the report.